**One reference brings in every submodule**

A single mention of `vendor/tool` in a config file, or in a file beneath a component directory, can make Claude Code v2.1.295 or later fetch all of a marketplace repository's git submodules, if `vendor/tool` is a submodule's path. The same follows when a committed symlink, a root component directory (`bin/`, `hooks/`, `skills/`), or a path in the marketplace entry, `plugin.json`, `.mcp.json`, or `hooks/hooks.json` leads into any submodule. This all-or-none rule covers a plugin located at the marketplace root, declared with `"source": "./"`.